A runaway shell command could fill the model's context window with output. Anthropic's orchestration mode example (Claude API, Python SDK, `claude-opus-5-6`), which runs the `bash_20250124` tool locally, guards against this in its bash handler. It merges stdout and stderr, keeps at most 8000 characters of longer output and appends a note reading `(truncated at 8000 chars)`. Each command also runs under a 60-second timeout. Two constants hold these limits, one for output length and one for time:

```python
TOOL_RESULT_MAX_CHARS = 8000
BASH_TIMEOUT_SECONDS = 60
```